**Q: Hebbia MCP server for Claude: six tools, correct? Names?**

Correct. Hebbia's listing in the Claude marketplace on claude.com shows six tools for the Hebbia MCP server:

- `list_organizations`
- `list_projects`
- `list_sources`
- `ask_project`
- `ask_sources`
- `ping`

The names fall into a simple pattern. Three begin with `list_` and refer to organizations, projects and sources. Two begin with `ask_` and refer to a project and to sources. The sixth, `ping`, has no prefix. Note the singular in `ask_project` and the plural in `ask_sources`, and that organizations appear only in a `list_` tool name.